**How long a flagged message stays readable**

A message that Anthropic flagged for review comes with a deadline for reading it and for saving whatever copy you need. Access may end before that deadline arrives, so the item can become unreadable earlier than the stated time. In the Claude API's beta Compliance API, the Get Review Item response (`GET /v1/compliance/review/items/{item_id}`) gives the deadline as a date-time string in the field `content_expires_at`.